# Glossary: terms for failed and unfinished strict tool calls

These entries cover strict tool use on the Claude API, a stable feature enabled by putting `strict: true` on a tool definition.

**Mismatched call.** A strict tool call whose input departs from the tool's `input_schema`, or one that names a client tool missing from the request.

**`schema_enforcement_failed`.** A stop reason that, in rare cases on models later than Claude 5.5, ends a response after a mismatched call. Nothing in that response should be executed, and the response itself should be thrown away.

**Open block.** In a streamed response, a `tool_use` block for which `content_block_stop` never comes. It marks a call that ended unfinished after part of it was received. Its input is cut short, and it is the final block of the response. The stream closes in one of three ways: with `stop_reason: "schema_enforcement_failed"`, with an early stop like `max_tokens`, or with an `error` event.

**Whole-call delivery.** The streaming pattern in which a strict tool's input shows up in full at the end of the call, as opposed to parameter by parameter. Requests that carry a JSON output format are one example, and requests under Inference hooks are another.

**Strict server tool.** A server tool with strict mode on. It runs only on a call that matches. Code execution is the exception to that rule.

**Request governed by Inference hooks.** A request with two behaviors that matter for strict tools. Its streamed calls use whole-call delivery, and after a mismatched call its response can stop with `schema_enforcement_failed` instead of running server tools or MCP tools.